Compliance with SEP-2149 was the stated reason that a Model Context Protocol working group adopted its first charter on 2026-04-11. Co-Lead Cliff Hall wrote the changelog entry for that adoption. The group is the Inspector V2 Working Group, which is building a new web-based MCP inspector along with CLI and TUI versions that share a common Inspector Core.